`mcp_toolset` can serve as the `definition` of a tool added by value, which brings an MCP connector server's tools into a conversation already under way. The request needs both `inline-tools-2026-09-15` and `mcp-client-2026-09-15`; the second beta is offered on the Claude API and Claude Models on Google Cloud (Anthropic managed). The toolset sits in a `tool_addition` block inside an appended `role: "system"` message. Connection details for the server are not part of that block and remain in `mcp_servers`.